`token_lifetime_seconds` is a setting on a Workload Identity Federation rule, with a default of 3,600 seconds, and it is one of two bounds on how long a minted Anthropic access token for the Claude API lasts. The other bound is twice the remaining lifetime of the JWT from your identity provider (IdP). The smaller value applies, and the result never drops below 60 seconds. The JWT bound keeps the Anthropic token from outliving its upstream identity by more than a small margin.